A consultant named Ingrid builds agents for two different teams, each in its own workspace. One team asks whether their agent could be drawing on the saved notes belonging to the other.

She checks with the Anthropic Terraform provider (public beta). The `anthropic_beta_deployment` data source reads a deployment, a configured instance of an agent, and lists the resources attached to its sessions. For a memory store, `resources.memory_store.memory_store_id` gives the store's ID, which has the form `memstore_...`. The store must belong to the caller's organization and workspace, so a store from the other team's workspace would not satisfy that requirement. Printing the ID shows Ingrid exactly which store is attached:

```terraform
data "anthropic_beta_deployment" "team_a" {
  deployment_id = var.deployment_id
}

output "store_id" {
  value = data.anthropic_beta_deployment.team_a.resources[0].memory_store.memory_store_id
}
```